A project-management tool lets engineering leads ask for a plan to ship a feature. On Claude Sonnet 5.6, the estimates don't reflect a human team's pace, and the plans sometimes omit the schedule and the waiting periods of a staged rollout.

The cause is a short note that the Claude API adds to the system prompt, telling Claude Sonnet 5.6 its approximate writing speed. The model draws on that speed for rough time estimates. Given a task, Claude Sonnet 5.6 usually estimates as though it will do the work itself, and its plans might skip timelines and waiting periods.

The remedy is in the prompt: request a timeline and state who does the work. For example:

```text
Plan the checkout redesign. Include a timeline with rollout
waiting periods. Three engineers on our team will do the work.
```